Seating 300 wedding guests around feuds, plus-ones, and table sizes is a hard puzzle. An event planning app hands it to Claude Opus 4.7 (`claude-opus-4-7`) with a bare request, and the developer notices that the model never reasons before it answers.

Claude Opus 4.7 and Claude Opus 4.8 (`claude-opus-4-8`) have thinking off by default. They think only when the Messages API request sets the `thinking` parameter. Both support one kind, adaptive thinking, in which Claude determines when and how much to think. The legacy form, `type: enabled` with a `budget_tokens` value, returns a 400 error on these two models.

With the `ant` CLI, the fix is two lines of YAML:

```bash
ant messages create <<'YAML'
model: claude-opus-4-7
max_tokens: 16000
thinking:
  type: adaptive
messages:
  - role: user
    content: Seat these guests at tables of ten.
YAML
```